A wedding planner's first draft of instructions for Claude is a wall of capitalized commands, each tied to one of three past events. She asks how to make it work for weddings she hasn't planned yet.

The skill-creator skill in Anthropic's claude-plugins-official repository gives writing-style advice for skills that fits her problem. It says to explain to the model why things are important "in lieu of heavy-handed musty MUSTs." It also says to use theory of mind and to try to make the skill general, not super-narrow to specific examples. The process it recommends is to start by writing a draft, then look at it with fresh eyes and improve it.

Applied to her draft, a line such as "MUST list vendors first" becomes a sentence explaining why vendors come first, and rules drawn from three events are reworded to cover weddings generally.